For an agent in a Claude Code plugin to work autonomously, handling complex, multi-step tasks independently, two things deserve the developer's main attention. One is triggering conditions that are clear, stating when the agent should be used. The other is a comprehensive system prompt, the text that defines the agent's behavior. This priority is the advice of the agent-development skill, one of the skills in the plugin-dev toolkit in the anthropics/claude-plugins-official repository.